**Q: I'm setting up Claude Managed Agents sandboxes on GKE. Do I install the Agent Sandbox controller myself, and do I have to work out which API version it speaks?**

Neither. On GKE you enable the Agent Sandbox add-on:

```sh
gcloud beta container clusters update CLUSTER --enable-agent-sandbox
```

Then add a GKE Sandbox node pool, created with `--sandbox type=gvisor`, so that the session pods can run under gVisor. On Autopilot the pool is provisioned for you.

As for the API version, the add-on serves `v1alpha1`, `v1beta1` or both, depending on the GKE version. The `cma-sandboxes` Helm chart, which installs the sandboxes, asks the cluster which one it serves. The cluster must also enforce NetworkPolicy, through Dataplane V2 or through Calico on a Standard cluster.